When a project has to remain on the classic version, Claude explains the reason to the user. The project may be shared, or it may be one of some projects with local folders or scheduled tasks. The organization may have custom data retention, which blocks the move at launch, or the user may be trying from Claude Mobile, where it can't be started. Most other projects can be upgraded by their creator to the new version of Claude projects, a public beta on Team and Enterprise plans.